A team that wants one model to accept a thinking token budget on every platform offering extended thinking (`thinking.type: "enabled"` with `budget_tokens` on the Messages API) has a single candidate. The platforms span the Claude API, both Amazon Bedrock offerings, Claude Platform on AWS, both Google Cloud offerings and both Microsoft Foundry hostings. Claude Opus 4.5 misses two of them, Amazon Bedrock outside bedrock-runtime and Foundry hosted on Azure. The model that covers them all is Claude Haiku 4.5.